Only one Kubernetes workload at a laundry-pickup service should reach the Claude API: the one whose token subject is `system:serviceaccount:prod:worker`. The developer worries that a field with "prefix" in its name will also admit the neighboring `system:serviceaccount:prod:worker-debug`.

It will not. In a Workload Identity Federation rule, which lists the conditions an incoming JWT must meet, `subject_prefix` is an exact match unless the value ends in `*`:

| `subject_prefix` value | Behavior |
|---|---|
| `system:serviceaccount:prod:worker` | Exact match; only that subject passes |
| `system:serviceaccount:prod:worker*` | Prefix match; `worker-debug` passes too |

Leaving off the trailing `*` gives the developer the single-workload rule. If the requirement later becomes more complex than an exact or prefix match can express, the rule's `condition` takes a Common Expression Language (CEL) expression.